**Q: Claude Code fell back from Opus 5.5 to Opus 4.8 after a safety flag. Opus 4.8 defaults to `high` effort, so am I on `high` now?**

No. When a safety flag moves your session to a fallback model, Claude Code keeps the effort level that the flagged request ran at. A session on Opus 5.5 at its default `medium` stays at `medium` on Opus 4.8, despite that model's `high` default.

The carried-over level ends once you choose an effort level, pick a model in `/model`, or resume the session later. A level set for one turn, through `ultrathink` or a skill's `effort` frontmatter, applies to that turn only. Run `/effort status` to see the session's level.